Sending no thinking configuration at all can be a valid way to run adaptive thinking, the Claude API mode where the model sets its own amount of reasoning. It works only on models whose thinking is always on or on by default. Claude Opus 4.6 is not one of them: leaving the setting out turns thinking off there. Such a model needs the `thinking` field (C# and Go: `Thinking`) set explicitly to the adaptive type, with no `budget_tokens` beside it, as in this Python SDK call:

```python
client = anthropic.Anthropic()

client.messages.create(
    model="claude-opus-4-6",
    max_tokens=16000,
    thinking={"type": "adaptive"},
    messages=[{"role": "user", "content": "..."}],
)
```